Agent loops and long conversations that needed smaller requests had a beta option on the Messages API from November 2, 2026. The API held the conversation on the server, later requests carried just the new messages, and time to first token went down. A pause mattered, since the stored conversation expired 5 minutes after its last request, and deletion followed no more than 1 hour after its last use. The feature was called message threads, and its beta header was `message-threads-2026-08-12`.